The session tool runner that ships in the Python, TypeScript and Go SDKs executes custom tools for a Claude Managed Agents session, and it can execute the same call more than once. If the process dies while a tool is running, that tool runs again. Write every custom tool given to the runner so that a repeat is safe. A tool that only fetches the weather needs little thought, while one that changes something needs to be built so that a second run does no harm.